Suppose a maintainer worries that the agents translating her library will never look at the table of hard decisions prepared for them. Anthropic's Claude Code Migration Kit handles this in its gap inventory prompt. The gap inventory is the table of per-site answers for cases that the rulebook's defaults won't cover. Claude is told to put the inventory at a fixed, committed path and to queue a rulebook rule that delegates these decisions to the inventory by path. The reason given is that "the rulebook is how every implementer finds out the inventory exists." Queuing is the limit of Claude's role here. The human applies that rule with the first amendment batch, and Claude is told never to apply it, so the maintainer makes that rulebook edit herself.